**Three things the numbers can say**

Replaying a sample at a cheaper and a costlier Claude API effort level ends in one of three findings. The cheaper level may already do the work. The costlier level may demonstrably pay for itself, which replaces a fear with a measurement. Or particular tasks may change outcome, and these are worth listing, since they suit retrying failed runs at higher effort or raising effort only on selected user turns. The findings are labeled flat, steep and mixed.